**Showing who is in a Zoom Video SDK session, in Vue 3**

A live roster that shows each person's name and whether their video is on comes from two participant fields in the Vue 3 example of the Zoom plugin for Claude: `displayName` and `bVideoOn`, with `userId` as the list key.

```vue
<div class="participants">
  <div v-for="p in participants" :key="p.userId">
    {{ p.displayName }} - {{ p.bVideoOn ? 'Video On' : 'Video Off' }}
  </div>
</div>
```

Three Zoom Video SDK client events trigger a refresh of that roster: `user-added`, `user-removed` and `user-updated`. All three share one handler, which replaces the whole list with `participants.value = client.value.getAllUser()`.